**Jackson Databind and tool classes in the Anthropic Java SDK**

Jackson Databind (`com.fasterxml.jackson.databind`) is the library that the Anthropic Java SDK relies on to deserialize tool inputs. A tool input is the set of parameters in a tool call from Claude, and the library converts it into an instance of the Java class that defines the tool. Jackson Databind is unable to instantiate non-static inner classes. The SDK inherits that limit, so a tool class has two valid placements: top level, or nested with the `static` modifier.

```java
class WeatherTools {
    static class GetWeather {
        public String location;
    }
}
```